There is no need to close a Claude Managed Agents event stream in order to answer a paused tool call. From inside the PHP loop, the application posts two pieces of information: a verdict, `'allow'` or `'deny'`, and the ID of the event that requested approval. Streaming then carries on. In the beta namespace of PHP SDK 1.0.0 and later, those two values are the `result` and `toolUseID` arguments of `ManagedAgentsUserToolConfirmationEventParams::with()`.

```php
use Anthropic\Beta\Sessions\Events\ManagedAgentsUserToolConfirmationEventParams;

foreach ($stream as $event) {
    if (in_array($event->type, ['agent.tool_use', 'agent.mcp_tool_use'], true) && $event->evaluatedPermission === 'ask') {
        $client->beta->sessions->events->send($session->id, events: [
            ManagedAgentsUserToolConfirmationEventParams::with(result: 'deny', toolUseID: $event->id),
        ]);
    }
    // status checks that break the loop go here
}
```